The office manager of a dental practice noticed that her AI scheduling assistant had moved two appointments, and nothing on screen had shown it acting. She asked the vendor's developer, Mei, how the app ought to behave.

The app connects to the calendar through tools in the Model Context Protocol (MCP), which are operations a server lets a language model invoke. For trust, safety and security, MCP specification version 2026-07-28 says a human SHOULD always be in the loop with the ability to deny tool invocations. Mei has three recommendations to follow. The application SHOULD provide UI that makes clear which tools are exposed to the AI model. It SHOULD insert clear visual indicators whenever a tool is invoked. It SHOULD also present confirmation prompts for operations, so the manager can refuse a rescheduling before it happens.